Raw sequencing counts took Noor's team weeks to produce, and she is nervous about letting analysis code near the originals on the lab server. She has been thinking about duplicating the whole directory first.

On a machine connected to Claude Science with remote control (the sandboxed HTTPS connection set up with one command), Claude by default reads data folders without changing them. Results go to the folder chosen during setup, which is `~/claude-science-work` if she pressed Enter at that prompt.

To point Claude at the data, Noor names the folder when she asks for an analysis:

```text
Plot the counts in /data/liver-rnaseq.
```

Under the default behavior, Claude reads from `/data/liver-rnaseq`, leaves its contents as they are, and saves results in her results folder. Reports and exports are kept separately, in `~/claude-science`.